After logging an expense through the email agent demo (`anthropics/claude-agent-sdk-demos`), a café owner sees only a line of text. She would like the refreshed chart to appear, and her developer has been squeezing totals into the message string as a stand-in.

The email agent's UI State and Components Specification adds an optional `components` field to `ActionResult`, the object an action handler returns, so that actions can return component instances to render. The TypeScript shape:

```typescript
interface ActionResult {
  success: boolean;
  message: string;
  data?: Record<string, unknown>;
  components?: ComponentInstance[];
  suggestedActions?: ActionInstance[];
  refreshInbox?: boolean;
}
```

`success` and `message` are required on every result. `data`, `components`, `suggestedActions` and `refreshInbox` are optional. The developer keeps a short `message` and adds a `components` array holding one instance that points at the chart component and at the UI state it should display.